A translation agency's job board downloads signing keys once at startup, keeps them in memory, and grabs the first one in the list to check Claude account logins. Restarting the server has become the team's cure for unexplained login failures.

Two rules for manual verification in Sign in with Claude (beta) replace both habits. First, the right key is the one whose `kid` and `alg` both match the ID token's header, where `kid` names the signing key and `alg` the algorithm. Position in the list isn't the test, and neither is one field alone. Second, the keys rotate, so a stored copy can go stale. When no key matches, the server fetches the keys again from the `jwks_uri` in the discovery document and looks once more. If the fresh set has no match either, the server rejects the ID token.